**Q: I'm a terrible planner and usually decide what to do the morning of. My partner books everything months out. Is the GetYourGuide plugin for Claude meant for both of us, or just people like her?**

It is pitched at both of you. GetYourGuide's listing in the Claude marketplace addresses travelers who are "booking ahead or looking for last-minute ideas", which covers your partner's habit and yours. According to that listing, the plugin helps with three parts of trip planning: building an itinerary, finding inspiration, and keeping everything organized in one place. That description is GetYourGuide's own account of what the plugin is for.